**An error that may hide a successful allowlist write**

SDKs are able to resend a request on their own. One attempt to overwrite an organization's IP allowlist might therefore apply, and a later attempt might still end in an error. Seeing that error does not prove the list is unchanged, so pause for a few seconds, read the list, and only then decide whether to send the request again. This caution concerns the Claude API's beta Replace IP Allowlist endpoint, `POST /v1/organizations/ip_allowlist`.